**Worked example: spotting MCP's control patterns while using Claude**

The Model Context Protocol (MCP) gives servers three core primitives, each with a different controller: Claude controls tools, the application controls resources, and the user controls prompts. Three everyday moments with Claude show what each kind of control looks like.

**Moment one: a calculation.** A person asks Claude to calculate the square root of 3 using JavaScript, and a JavaScript execution tool is available. Claude recognizes that code must be executed, selects that tool and uses it to provide the answer. Neither the application nor the person told Claude to pick the tool. The decision came entirely from the model, which is the pattern of an MCP tool.

**Moment two: attaching a document.** In Claude's web interface, the person uses "Add from Google Drive". The application fetches a list of available documents and shows them in the UI. Once a document is selected, the application injects its content into the chat context. Fetching, displaying and injecting are all handled by the app, which is the pattern of an MCP resource.

**Moment three: starting a common task.** Below the chat input in Claude's interface are workflow buttons for quickly beginning tasks like writing, learning or coding. The workflow is defined in advance and starts when the person clicks, which is the pattern of an MCP prompt.

| Moment | Who is in control | Matching primitive |
|---|---|---|
| Square root of 3 in JavaScript | Claude | Tool |
| "Add from Google Drive" | The application | Resource |
| Workflow buttons below the chat input | The user | Prompt |